**Q: If Claude calls three tools in one response, I send three separate user messages back, right? And when does the loop stop?**

The Python agent loop in the Claude Cookbook context engineering notebook sends just one. It appends the assistant message, then a single `user` message whose content is a list with one `tool_result` block per call, matched by `tool_use_id`:

```python
messages.append({"role": "assistant", "content": serialized})
if not tool_calls:
    break

tool_results = []
for call in tool_calls:
    result = execute_research_tool(call["name"], call["input"], notes)
    tool_results.append(
        {"type": "tool_result", "tool_use_id": call["id"], "content": result}
    )
messages.append({"role": "user", "content": tool_results})
```

A response with no `tool_use` blocks is taken as the final answer and ends the loop. It otherwise stops after `max_turns` turns (12 by default), or earlier if the API rejects the request with `anthropic.BadRequestError`.